**Incident review: a forced stop that left a tool running**

This illustrative incident involves a self-hosted Claude Managed Agents (beta) environment with a Python SDK worker.

*What happened.* A session called a slow custom tool, written as a synchronous function with `@beta_tool`. An engineer decided to end the session through `POST /v1/environments/{environment_id}/work/{work_id}/stop`, which asks the worker handling that session to shut it down. The first attempt failed because `ANTHROPIC_WORK_ID` was missing. That variable isn't set automatically on operations tooling, so the engineer set it to the target item's ID and ran:

```python
import os

import anthropic

client = anthropic.Anthropic()

work = client.beta.environments.work.stop(
    os.environ["ANTHROPIC_WORK_ID"],
    environment_id=os.environ["ANTHROPIC_ENVIRONMENT_ID"],
    force=True,
)
print(work.state)
```

The work item was marked `stopped`, yet the tool was still executing on the worker host minutes later.

*Why.* Two documented behaviors combined. First, `force=True` marks the item `stopped` immediately and skips waiting for the worker's confirmation. It doesn't reach the worker faster, since the worker finds out on its next heartbeat either way. Second, a Python SDK worker has no means to cancel a synchronous custom tool. It waits for such calls for at most 150 seconds altogether, then posts an error result for each unfinished call and leaves the tool itself running.

*Changes made.* The team's notes now say that `stopped` after a forced stop doesn't show that a tool call has ended. The same note covers the CLI form, `ant beta:environments:work stop` with `--force`. Engineers also check the worker host for a leftover synchronous tool after stopping a Python SDK worker's session.